When only one answer makes sense, a question should not let the user select several. Choosing an authentication method is such a case:

```markdown
Question: "Which authentication method?"
multiSelect: false  // Only one auth method makes sense
```

A question like "Which features do you want to enable?" is different, since the user might want none, some or all of the features, and it calls for `multiSelect: true`. The setting belongs to the AskUserQuestion tool used in Claude Code slash commands, and the distinction is drawn in the interactive-commands reference of the command-development skill (plugin-dev plugin, anthropics/claude-plugins-official).